To learn when a fleet of Claude Code self-hosted runners no longer shares one version, count the distinct `version` values on `claude_code_self_hosted_runner_info` in Prometheus:

```
count(count by (version) (claude_code_self_hosted_runner_info)) > 1
```

With `for: 30m` and severity `info`, this check is the sample alert called `ClaudeRunnerVersionDrift`, and its settings can be tuned for your fleet. Runners are the processes that carry out Claude Code cloud sessions on hosts you operate, as part of self-hosted environments, which Team and Enterprise plans have in public beta.